The runner-infra triage reference in Anthropic's oncall-kit, a fictional worked example about CI runner failures, lists four symptoms of its failure class. In the first, jobs are queued but do not start, and queue age climbs. In the second, jobs start and then die mid-run from OOM (out of memory), disk or network problems. The third is one runner class being unhealthy while the others are fine. The fourth is capacity errors from the cloud provider, where an instance type is unavailable.